Worry about what AI might do to creative industries made the head of Gumroad, an e-commerce platform for digital creators, wary of the technology at the start. What changed his mind, by his own account, was watching Claude raise productivity while leaving human creativity in place. "I realized AI could be a powerful tool for creators and our team," said that CEO, Sahil Lavingia, in Anthropic's case study on Gumroad.